# Worked example: moving to Claude on a Team plan with legacy memory

Priya, a developer, joins a company whose Claude Team organization is among the small number still on the legacy memory experience. Her updated Settings layout shows **Generate memory from chat history**, which confirms it. She wants Claude to have the context that her previous AI service built up.

On Claude's home screen on the web, she clicks "Get started" on the "Import memory to Claude" card. Selecting "Start import" in the **Memory** section of **Settings > Your Claude** (**Settings > Capabilities** in the older layout) would have opened the same flow. The screen presents the recommended export prompt together with a text box.

Priya sends the prompt to her old service. It asks for her instructions about tone, format and style, her personal details (name, location, job, family, interests), her projects, goals and recurring topics, the tools, languages and frameworks she uses, her preferences and corrections, and anything else stored. The prompt can be edited to exclude sensitive information before import, though Priya uses it as written. Her old service can generate files, so she also requests a Markdown version to keep.

Back in Claude, she pastes the result into the text box and clicks "Add to memory." Once her memory has updated, she clicks "See what Claude learned about you," and a new conversation starts with "I updated my memory. What did you learn about me?"

The reply covers her projects and frameworks but not her hiking hobby. That outcome fits the design: Claude's memory focuses on work topics to collaborate better, and unrelated personal details may be dropped. Imports are also experimental, so other items can be missed too.